The `slack_channel_id` query parameter of `GET /v1/organizations/claude_tag/slack_channels`, the beta Claude Tag List Slack Channels endpoint in the Claude API, expects Slack's identifier for one channel of the workspace named in `slack_workspace_id`. A channel object shows this identifier at `slack.channel_id`, with a value like `C0456EFGH`. The channel object's top-level `id` field is a separate value and does not belong in this parameter.